While configuring a shared HTTP client template, an integration engineer named Kwabena has to fill in a table of request headers for looking up a single role in his organization. He wants to know which headers this call recognizes and which he may leave blank.

For the Get Compliance Role endpoint of the Claude API, `GET /v1/compliance/organizations/{org_uuid}/roles/{role_id}`, two headers are listed. `anthropic-version` is a string, and Anthropic's example request sets it to `2026-10-21`. `x-api-key` is also a string, but it is marked optional.

Kwabena fills in the version row like this:

```
anthropic-version: 2026-10-21
```

He can leave the `x-api-key` row empty in the template. Anthropic's example request omits that header too and supplies a compliance API key through `Authorization: Bearer $ANTHROPIC_COMPLIANCE_API_KEY`.